**My understanding is that managed SSH connections in Claude Desktop are fully locked, so users can never change what I deliver. Correct?**

Only partly. Inside the Claude Desktop app, users can't edit or delete a managed connection, meaning one that an administrator delivered with the `sshConfigs` key. They can still add connections of their own in the app. There is also an exception outside the app: if a user's own Claude Code settings contain a connection with the same `id` as a managed one, the user's connection replaces it. For example, a user-defined connection with the `id` `build01` takes the place of your managed `build01`.